Cloud platform credentials are how code authenticates when it calls Claude through a cloud platform: each platform's own credentials apply. This holds for Claude Platform on AWS, Claude Models on Google Cloud, Claude in Microsoft Foundry, and both Amazon Bedrock paths, `bedrock-mantle` and `bedrock-runtime`. CLI sign-in, Workload Identity Federation, App Attest and Developer API keys are the methods for accounts and organizations in the Claude Console (`platform.claude.com`).